`/call-summary` is one of the skills in Claude's Sales plugin. It takes a call transcript or call notes and turns them into three things: a customer follow-up email draft, an internal chat summary, and proposed CRM updates. Like other skills, it is a saved set of instructions for one task, and it becomes usable in any chat once the Sales plugin is added:

```
/call-summary
```